The `setting_name` field is the route from a Security posture control to a value suited to comparison in code, in Claude Platform's Compliance API. It holds the `name` of an entry in the same organization's effective settings. Use that entry rather than parsing `current_value` or `desired_state`, which are display text that can be reworded. Three cases need handling: `setting_name` can be `null`, the lookup can find no entry, and one `setting_name` can belong to two controls.